Last year's price list had slipped into every prompt. A bakery-supply wholesaler's developer noticed it right after his Ruby task sent a large run of catalogue copy to Claude, and he wanted the run stopped rather than left to continue for hours.

A Message Batch, the Claude API's grouped submission of requests, can be canceled by ID. In the Claude Ruby SDK the call is:

```ruby
client.messages.batches.cancel(batch.id)
```

The ID is the one returned by `client.messages.batches.create`. A batch can take up to 24 hours, so storing that ID at creation keeps it at hand for a moment like this. When reading results with `client.messages.batches.results_streaming(batch.id)`, his code should handle `:canceled`, one of the four result types alongside `:succeeded`, `:errored` and `:expired`. These values are Symbols.